**What exactly do I gain, and what do I lose, by setting `eager_input_streaming: true`?**

The flag goes on a user-defined tool in a streamed Claude API request, and it switches off input buffering for that tool. You gain speed of delivery: fragments of the tool's input stream as they are generated, the first one arrives immediately, and the fragments are longer.

You lose the validation that came with buffering. The API no longer validates the parameter, so the accumulated input can be invalid JSON, and your client must be able to handle that. Validate the parsed input against the tool's schema before running the tool. One exception applies: on Claude Opus 5.6 and Claude Sonnet 5.6, a tool that also sets `strict: true` is still checked, and its input can arrive all at once at the end.